An app that authenticates to the Zoom Meeting SDK with a JWT token sees just one IAuthServiceEvent callback fire, according to the partner-built Zoom plugin's implementation guide; the rest are for user login. That one callback, which carries the token validation result, is `onAuthenticationReturn(AuthResult ret)`. The outcome of a user login, including why it failed, arrives through a different method: `onLoginReturnWithReason(LOGINSTATUS ret, IAccountInfo* pAccountInfo, LoginFailReason reason)`.